**Root-level `SKILL.md` in a Claude Code plugin**

A `SKILL.md` file at the root of a plugin gained recognition in Claude Code 2.1.142, released May 14, 2026. Such a plugin was surfaced as a skill. Two conditions applied together: the `SKILL.md` had to sit at the plugin's root level, and the plugin had to have no `skills/` subdirectory.